**When a helper supplies the settings**

Yuki, a platform engineer at a logistics startup, uses a helper to supply Claude Code's managed settings on developer machines. Claude Desktop reports `sandbox.enabled: true` as missing, and setting `parentSettingsBehavior` to `"merge"` changed nothing.

With a `policyHelper`, merging isn't available: Claude Code never merges Claude Desktop's values with a helper's output. The fix is to add the limits named in the Code session message, or in the `main.log` warning, to what the helper returns. The message leaves out some values, such as folders, commands, and addresses, so Yuki looks those up in her configuration.

The change reaches beyond Claude Desktop. Everything that the helper returns also applies to Claude Code in the terminal and in IDEs on the device. If the message persists once every limit is returned, she updates to Claude Desktop 19.56994.0 or later.